**Claude keeps working while delegated tasks run**

Delegating a task in Claude Code does not have to hold up the main session: Claude can carry on with other work and be notified once the delegated work is done. A gradual rollout had offered this earlier, and running subagents in the background then became the default. General availability of Claude in Chrome came in the same release, which was Claude Code 2.1.198.